An audit tool in Claude Enterprise that only lists the ranges on the IP allowlist has no need for write access to the beta Admin API endpoints, and granting it carries serious risk. Whoever can replace the list can open it to all IPv4 addresses or cut off every covered system but their own. In a Claude Console organization, production API traffic is among those systems. An Enterprise key with `write:ip_allowlist` also stays valid when its creator leaves or moves to another role. The scope for the read-only tool is `read:ip_allowlist`.